A small print shop runs a row of 3D printers through an assistant built on the Claude API. The job queue accepts one instruction, waits for the printer to acknowledge it, and only then takes the next. Claude sometimes answers with several tool calls in one response, and the developer has been searching the request's top-level fields for an off switch.

That behavior is parallel tool use, and it is on by default. The switch is `disable_parallel_tool_use: true`, and it is not a top-level request parameter. It goes inside the `tool_choice` object, next to `type`:

```json
{
  "tool_choice": {"type": "auto", "disable_parallel_tool_use": true}
}
```

With the type `auto`, shown here, Claude calls at most one tool per response. The effect of the flag depends on the `tool_choice` type. A request that leaves the flag out keeps parallel tool use on, so a response may still hold several `tool_use` blocks.